**Running a tool that Claude requested on an MCP server**

After Claude requests a tool, the application has to get that tool executed on the Model Context Protocol (MCP) server. It forwards the tool's name and the input parameters that Claude supplied, then collects whatever the server returns. In a custom Python MCP client class, this is a single awaited call on the client session from the MCP Python SDK:

```python
async def call_tool(
    self, tool_name: str, tool_input: dict
) -> types.CallToolResult | None:
    return await self.session().call_tool(tool_name, tool_input)
```

The method that performs this step is `call_tool()`.